**Skip workflow update (configure secrets only)** is a choice in `/install-github-app`, the Claude Code command that sets up the Claude Code GitHub Action. It is available when the repository already contains a `claude.yml` workflow file, in which case an update prompt appears instead of the usual workflow list. Selecting this choice keeps your existing file. After picking it, also skip the step of creating and merging a pull request.